`open`, `close`, `engagement_started` and `engagement_ended` are the events that a Zoom Virtual Agent host app reacts to, according to the virtual-agent skill of the Zoom plugin for Claude. Reacting to them is the fifth of seven lifecycle steps. It follows registration of event callbacks in step three and the start or display of the engagement in step four.